**Confirming that AI-recommended teaching materials are real**

A recommended book, video or curriculum is easy to verify, since it either exists or it doesn't. Teachers can use that property to probe whether AI makes things up. In a chat with Claude, the teacher requests two or three specific resources for teaching a familiar topic and looks up a minimum of one of them. Claude Academy's course AI Fluency for K-12 Educators presents this check as the hallucination test within its "Testing the edges" exercise.